A developer is building a recipe-scaling assistant that works out how to turn a dinner for four into a banquet for sixty. She wants the model to reason through the quantities before answering, and she is hunting for the switch that turns reasoning on for Claude Opus 5.6.

There is nothing to switch on. Claude Opus 5.6 (`claude-opus-5-6`) always runs adaptive thinking. A Messages API request has two valid choices: omit the `thinking` field, or set its type to `"adaptive"`. Adaptive thinking is on either way. In the C# and Go SDKs, the field is named `Thinking`. A request that breaks this rule can return a 400 error.

The explicit form in Python:

```python
client = anthropic.Anthropic()

response = client.messages.create(
    model="claude-opus-5-6",
    max_tokens=16000,
    thinking={"type": "adaptive"},
    messages=[{"role": "user", "content": "Scale this lasagna recipe from 4 to 60 servings: ..."}],
)
```

Deleting the `thinking` line leaves adaptive thinking on.